**Choosing where a Cloud KMS key for Claude lives**

Latency is a reason to prefer certain locations when creating a Google Cloud KMS key for Claude Platform, Claude Enterprise, or Claude Models on Google Cloud (Anthropic managed). It is lowest in `us-central1` or `us-east5`, although every other Cloud KMS location is also accepted. A second choice at creation is how the key is protected, and Anthropic's strong recommendation for customer-managed encryption keys (CMEK) is HSM protection.